Drafting can be handed to Claude when a developer needs an initial prompt for classifying support tickets. What comes back is a first version of the routing prompt. The tool for this lives in the Claude Cookbook: the `anthropics/claude-cookbooks` repository holds a notebook at the path `misc/metaprompt.ipynb`, known as the metaprompt recipe.